Priya runs the backend for a small travel startup and has inherited a server whose environment file holds an Anthropic API key with no label. Before she touches anything, she wants the Claude API itself to tell her whose account the key is tied to.

The Claude API's Get Current Organization endpoint answers that question. It is a `GET` request to the path `/v1/organizations/me`, and it retrieves information about the organization associated with the authenticated API key, meaning the key that was sent with the request.

```bash
curl https://api.anthropic.com/v1/organizations/me \
    -H 'anthropic-version: 2026-10-21' \
    -H "Authorization: Bearer $ANTHROPIC_API_KEY"
```

With the inherited key stored in `ANTHROPIC_API_KEY`, Priya gets back an `OrganizationInfo` object describing the organization behind that key.